**Decision guide: shaping a Claude moderation prompt for your community**

The Claude Cookbook recipe "Building a moderation filter with Claude" (published March 3, 2024) has Claude sort user text into ALLOW or BLOCK using guidelines written in the prompt. It demonstrates two policies and a prompting technique that suit different situations.

**If most content is welcome, name the exceptions.** The recipe's general guidelines block the promotion of violence, illegal activities or hate speech, explicit sexual content, and harmful misinformation or conspiracy theories. The ALLOW side is one line saying that most other content is allowed as long as it is not explicitly disallowed.

**If the community has one subject, describe both sides.** The guidelines for a rollercoaster enthusiast forum block anything unrelated to rollercoasters, theme parks or the amusement industry. They also block explicit violence, hate speech, illegal activities, spam, advertisements and self-promotion. The permitted list covers talk about designs, ride experiences and park reviews, news and rumors about new rollercoaster projects, respectful debates, and mild profanity that is not directed at individuals.

**If the policy changes, edit the text.** Moving between these policies needs no new function. The recipe's Python helper `moderate_text(user_text, guidelines)`, which sends the filled-in prompt to Claude and returns the label, receives a different string as its second argument. Rewording the descriptions or examples under BLOCK and ALLOW is how the filter is tuned.

**If you want to improve the judgments, consider chain of thought.** Chain-of-thought (CoT) prompting has Claude work through its reasoning step by step instead of giving only the final output, and the recipe names it as a technique that can enhance moderation. To use it, change the prompt so that it explicitly tells Claude to break its process into clear steps inside `<thinking>` tags.